Each workspace list in a key policy must be updated before a customer-managed encryption key (CMEK) is attached to a further workspace on Claude Platform on AWS. This holds when the AWS KMS key policy lists workspaces. The new workspace's compartment ID goes into the `StringEquals` entry, and its workspace ARN goes into every `aws:SourceArn` array the policy has. A workspace ARN takes this form:

```text
arn:aws:aws-external-anthropic:<REGION>:<AWS_ACCOUNT_ID>:workspace/<WORKSPACE_ID>
```